**`config.networking` on a Managed Agents cloud environment**

`config.networking` sets the network access of a cloud environment in Claude Managed Agents. In Ruby it is a hash nested inside the `config` argument of `client.beta.environments.create`. The value below selects limited networking through `type: "limited"`, allows package managers through `allow_package_managers: true`, and allows MCP servers through `allow_mcp_servers: true`.

```ruby
config: {
  type: "cloud",
  networking: {type: "limited", allow_package_managers: true, allow_mcp_servers: true}
}
```